# Decision guide: page, ping or route a CI test failure

Anthropic's On-Call Kit (anthropics/oncall-kit) includes a fictional example triage reference, `test-failures.md`, that separates failures worth a page from those that are not. This guide follows its example rules.

**How wide is the failure?** Compare the failure rate by pipeline for the last 6 hours with the same window yesterday, to see whether it touches one pipeline or all, and one test or many. The reference writes the query as:

```
(query: {{metrics}} → ci.test.failure_rate by pipeline)
```

**Is it broad and blocking merges?** If both hold, it is a page-severity incident per `ONCALL.md`. Tests failing across unrelated PRs, rather than on one branch, is one of the reference's listed symptoms.

**Is a single test flaking?** Send a business-hours ping to the owning team, not a page. If the test flakes more than 10% and its history shows flakes clustered on one runner class, the example table suggests resource contention on that class. It routes the problem to the runner-infra owner and suggests a temporary skip with an expiry. That row is marked unverified, so it is a hypothesis.

**Is it green locally and red in CI?** When the test reads wall-clock time or the network, the usual cause is a hermeticity bug in the test. Route it to the test owner via CODEOWNERS and do not treat it as an infra incident.

**Was a filter or config change reverted?** Expect resolution in about 30 minutes. An executed-test count that has not recovered by then means the hypothesis is wrong, so return to the first checks with the skip-set ruled in rather than out.